**Q: I've written agent prompts for years. Why bother with this back-and-forth process for Agent Skills when I could get it right from experience?**

Experience is one of three inputs, and iterative development combines all of them. You provide the domain expertise. Claude A, the instance helping to author the Agent Skill, identifies what an agent needs. Claude B, the instance using the Skill on real work, reveals gaps through actual usage. Refining in rounds means the Skill improves on the basis of observed behavior rather than assumptions. As an example, a Skill might mention filtering out test accounts, and Claude B might still write a regional sales query without that filter. Watching Claude B work surfaces the miss, and Claude A can then recommend making the rule more prominent.